**What Fibtec's ETL Integrator does**

Fibtec's ETL Integrator is a plugin that lets a user generate integration code from Claude Code. Its marketplace listing names three kinds of output: ETL (extract, transform, load) scripts, connectors for REST and for GraphQL, and webhook handlers. To produce them, the plugin drives a command-line client called `etlgen`.